**Q: In nf-core Sarek, BQSR failed on my non-standard reference and Mutect2 found nothing. In the samplesheet's `status` column I put 0 for tumor and 1 for normal. That's correct, isn't it?**

Those values are reversed. According to the nextflow-development skill's troubleshooting reference, part of the bio-research plugin in Anthropic's knowledge-work-plugins repository, 0 means normal and 1 means tumor in the `status` column. When Mutect2 reports no variants, the reference advises verifying the tumor/normal pairing and checking that column.

For a failing BQSR step, the advice is to check the known sites for the genome. With a non-standard reference such as yours, the step can be skipped:

```bash
--skip_bqsr
```

The reference offers that flag specifically for non-standard references.